**Key endpoints behind a privately issued certificate**

Your identity provider's HTTPS endpoints may use a TLS certificate from a private CA. Claude Platform's Workload Identity Federation supports such an issuer in either mode where Anthropic downloads the signing key set (JWKS), meaning `jwks.type` set to `discovery` or to `explicit_url`. When registering the issuer, include the optional string field meant for this case, `ca_cert_pem`.